**Do I need to type an exact command name to use the cleanup skill in MSApps Mac Agent Hygiene, or is it meant for ordinary requests?**

It is meant for ordinary requests. The skill, called `mac-agent-hygiene`, is one of three components of the MSApps Mac Agent Hygiene plugin in the Claude marketplace, and its description says it should be used when the user asks in everyday phrases. For disk space, those include "clean up the Mac", "the disk is full", "free disk space" and "why is my Mac full". For git worktrees, the description lists "stale worktrees" and "remove old worktrees". A request to "install the hygiene agent" is also among the examples. The plugin's slash command, `/hygiene-status`, is a separate component from the skill.